**Whom to ask about permitted ways to authenticate**

A developer at an agricultural research firm has an unusual setup in mind and can't tell whether his way of signing in to Anthropic's servers would be allowed. He has posted in two forums and received contradictory guesses.

The legal information for the Claude Science desktop app, which has closed now that Claude Science is in Claude, names where such questions go: Anthropic's sales team, at https://www.anthropic.com/contact-sales. He should describe his use case there and ask which authentication methods are permitted for it.

Asking matters because the app's method was restricted. It used OAuth tokens, credentials presented on behalf of a signed-in user. OAuth authentication is intended exclusively for purchasers of Claude Pro, Max, Team and Enterprise plans, for ordinary use of Claude Science and other native Anthropic applications, and Anthropic may enforce these restrictions without prior notice.